The Rate Limits API, part of the Claude Admin API, helps keep gateways and proxies aligned with an organization's real limits. A gateway that sits in front of the Claude API can read the current limits when it starts and then read them again on a schedule. This replaces hardcoded values, which drift out of date when Anthropic adjusts the limits.